Hye-jin, a freelance developer, is quoting a basic video room for a small architecture practice that hasn't committed to a paid Zoom plan. She needs to confirm that the essentials, such as sharing a screen of drawings, will be there.

The Zoom Video SDK UI Toolkit is a pre-built video chat interface whose components are switched through the `featuresOptions` config object. According to the Zoom plugin's reference in Anthropic's knowledge-work-plugins repository, these core components need no paid plan:

- `preview`: pre-session device selection and virtual background
- `video`: the video layout for sending and receiving
- `audio`: audio button and controls
- `share`: screen sharing
- `chat`: in-session chat
- `users`: the participant list
- `settings`: device config, virtual background and stats
- `viewMode`: grid/speaker view options
- `leave`: the leave/end session button

The architects' drawings go through `share`, so Hye-jin can set `share: true` without a paid plan.